A developer at a shipping firm builds a question-answering tool over internal reports. Broad questions work well, but when a dispatcher types an exact reference code, the tool returns passages on a related topic that never mention the code.

The tool is a RAG (retrieval-augmented generation) pipeline, which retrieves text chunks to answer a question, and it relies only on semantic search. Claude Academy's course "Claude with Amazon Bedrock" explains that semantic search alone does not always return the best results. It focuses on meaning rather than exact text matches, so it can miss exact keyword matches.

Precise keyword matching needs a different approach. The course recommends combining semantic search with lexical search, which finds exact keyword matches through classic text search, using an algorithm called BM25. The developer keeps the existing semantic search, runs BM25 in parallel with it, and merges the two sets of results.